An engineer building a contract-review tool sends Claude a long reference manual with every question. Nothing comes back for a noticeable stretch after each request, and she wants to know what fills that gap.

The measure for it is time to first token (TTFT): how long after a Claude API request is sent the response starts. The first token counts even when it is thinking and not answer text. TTFT has two parts. One is a floor that depends on the model. The other is the time to read whatever part of the prompt isn't cached.

For her tool, the manual adds to TTFT as long as it is uncached, so prompt caching targets the second part. The model's floor remains after caching. The gain in seconds from caching can be too small to see, so she should time cached and uncached versions on the same tasks in one run.